**If I roll out a config edit to our MCP tunnel in Claude Enterprise, what happens to tool calls that are still running?**

Open calls get a window to finish. When a tunnel client stops, it takes no new requests and gives the calls already open up to 60 seconds to end.

The procedure for this is called applying a change. It rolls out edited values or config files to a running tunnel stack, and its aim is to interrupt as few calls as possible. It has separate steps for Helm, Argo CD, `kubectl apply` and Docker Compose. Plan around the 60-second figure when you consider how long your MCP servers' calls stay open during a rollout.